# Troubleshooting: a custom search backend for Claude Desktop on 3P

**Applies to:** the built-in `websearch` server in Claude Desktop on third-party (3P), configured with `provider: "custom"` and a `customUrl` that names your own search server.

**The server never sees the search terms in the URL.** Claude Desktop substitutes nothing into `customUrl` and calls it exactly as written. The terms are in the body of an HTTP `POST`, as `{"q": "<search terms>"}`, with `Content-Type: application/json` plus any headers from `headers` and `headersHelper`.

**The same search appears two or three times in the server log.** In version 20.10192.0 or later, the app can resend a search up to two more times within 30 seconds. It does so when the server misses the deadline or answers with `429` or a 5xx status. The deadline is 15 seconds, and the answer needs a 2xx status.

**Some results go missing.** Check the response against the expected shape:

```json
{"results": [{"title": "...", "url": "...", "snippet": "..."}]}
```

Any result with no `url` is discarded, and no more than 10 results are used.

**Snippets are cut short.** The limit per `snippet` is 1,000 characters. Before version 20.10192.0, it is 600.

**You want timing and status for each call.** The built-in server emits a `builtin_websearch_call` event on the desktop application's own stream, with the search provider, query length, result count, duration, and status. The query text is never included. At the default `otlpDesktopLogLevel` of `error` the event isn't exported, so set the level to `info` or `debug`.